**Q: I'm looking at the Linux command channel example in the Zoom plugin for Claude. How does the bot's delegate get hooked up to the class that handles messages?**

A: The Zoom Video SDK example in `partner-built/zoom-plugin` (in the anthropics/knowledge-work-plugins repository) does the wiring in a constructor. `BotDelegate` derives from `IZoomVideoSDKDelegate` and overrides its callbacks. Its constructor builds a `CommandHandler`, the example's wrapper around the command channel, and registers a lambda with `SetMessageHandler`. That lambda takes the sender and the command string and passes both to the delegate's private `HandleCommand` method, which holds the application logic.

```cpp
BotDelegate(IZoomVideoSDK* sdk) {
    m_cmdHandler = new CommandHandler(sdk);

    m_cmdHandler->SetMessageHandler([this](IZoomVideoSDKUser* sender,
                                            const std::string& cmd) {
        HandleCommand(sender, cmd);
    });
}
```